Per-case checks, such as whether success criteria are unambiguous, require careful reading, which a case set of hundreds of items makes impractical. For a Claude API eval, the answer is to read between twenty and fifty cases closely. When cases carry a `tags[0]` value, the draw is stratified across it, and without one the cases are picked uniformly at random. This sampled reading is Tier 2 of the case-set audit. A person looking at a few raw cases as well finds problems that a checklist misses.